**I'm writing a runbook. What's the order of operations for getting an Idira SWA workload onto the Claude API with an in-memory token?**

Once the federation rule exists and matches the workload's SPIFFE ID, three steps remain for a token provider, the function that fetches the JWT-SVID from the Idira Secure Workload Access (SWA) Agent:

1. Connect to the SWA Agent socket by setting `SPIFFE_ENDPOINT_SOCKET`.
2. Set `ANTHROPIC_FEDERATION_RULE_ID`, `ANTHROPIC_ORGANIZATION_ID`, `ANTHROPIC_SERVICE_ACCOUNT_ID`, and `ANTHROPIC_WORKSPACE_ID` on the workload.
3. Call the Claude API with the provider passed to the SDK, running the call where the workload runs. A reply from Claude means the setup works.

Put a warning in the runbook at step 1: limit which processes can reach the socket. Any process able to fetch the workload's JWT-SVID can call the Claude API as that workload.